**`TUNNEL_DOMAIN` needs an Owner's check**

`TUNNEL_DOMAIN` in `.env` passes a Claude Enterprise MCP tunnel's domain, such as `abc123.tunnel.anthropic.com`, to a Docker Compose deployment. The stack's setup component, which can create the proxy's certificates, has no way to detect that this domain is wrong. For that reason, ask an Owner (an Owner or Primary Owner of the organization) to compare both the tunnel ID and the domain against the tunnel's page in claude.ai. In a Helm deployment, the file to compare is `values.yaml`.